**Where an Inference hooks verdict request can break, in order**

With Inference hooks, a Claude Enterprise organization has Anthropic hold prompts and tool calls until its own AI security server returns allow or deny. Each call to that server passes through stages, and the error type under **Recent errors** names the stage that failed. Some types also feed the circuit breaker, which stops enforcement after sustained failures attributable to the server.

1. **The URL's form.** An endpoint URL that can't be parsed, or that isn't `https://` on port 443, produces `DlpWebhookBlockedError`. Nothing is sent, and the breaker ignores it.
2. **The URL's host.** A host written as `localhost`, an IPv6 address, or a private or internal IP address produces `DlpWebhookDisallowedAddressError`, which counts. A hostname that merely resolves to such an address falls under the next stage.
3. **The connection.** `DlpWebhookTransportError` covers a connection that failed or dropped before a complete answer arrived: a name that didn't resolve or resolved to a private address, a refusal or reset, or a failed TLS handshake. It doesn't count.
4. **The wait.** If no verdict comes back within the timeout you set, the entry is `DlpWebhookTimeoutError`, which counts.
5. **The status.** Anything other than HTTP 200, redirects included, is `DlpWebhookStatusError`. It counts, and the entry can add the status and the size of the body Anthropic sent, as in `HTTP 413` · `1.3 MB`.
6. **The body.** A 200 that isn't a valid verdict, or that is larger than 64 KiB, is `DlpWebhookResponseError`, which counts.

A seventh type, `DlpWebhookRelayError`, marks a failure inside Anthropic's systems and doesn't count. In shadow mode, where a deny blocks nothing, none of the seven types moves the breaker.